The fingerprint `31DDDE24DDFAB679F42D7BD2BAA929FF1A7ECACE` identifies Anthropic's signing key for the apt repository of the beta Claude desktop app on Linux, and it should be the only fingerprint shown for the downloaded file. To confirm that the key is really Anthropic's before adding the repository to apt, a user prints it by running `gpg --show-keys /usr/share/keyrings/claude-desktop-archive-keyring.asc`.